A contractor's data-cleaning agent, written with the TypeScript Agent SDK, runs on his own laptop but refuses to launch on the client's managed workstation. He is commenting out options one at a time to find the cause.

Reading `startup_failure_reason` from the result message is faster. The field needs Agent SDK v0.3.274 or later, and setting `CLAUDE_CODE_STARTUP_FAILURE_RESULTS` to `1` in the `env` option reports every reason. Two values point at the client's policy.

`provider_not_allowed` (Claude Code v2.1.285 or later) means managed settings list the API providers this machine may use, and the session is set up for an unlisted provider or for an endpoint the settings don't pin. `sideload_flags_disabled` (TypeScript Agent SDK v0.3.331 or later and Claude Code v2.1.331 or later) means a flag or launch option violates the managed `disableSideloadFlags` setting. The first directs him to his provider configuration, the second to his launch options.